**Design note: human attention when Claude Tag runs ongoing work**

**Context.** In Claude Tag, Claude can hold an ongoing job in a channel, such as continuous work on a larger project. The person responsible stops directing each task and instead sets goals and directs the project.

**Constraint.** Under this arrangement the person's attention becomes the limit.

**Division of work.** The person sets the standard once. Routine cases go to Claude. Only the decisions that matter come to the person for review.

**Requests to make of Claude.** Two instructions follow from the constraint. Ask Claude to group its questions, and ask it to attach its recommendation to each decision it brings. A launch lead, for instance, can ask for scope and timeline questions in a grouped set, each with the option Claude recommends.

**How ownership grows.** Trust is extended one step at a time, and separately for each kind of task. The path begins with tasks that the person checks. After verifying more of Claude's work and coming to trust the results, the person can scope Claude to bigger pieces, up to an ongoing job that Claude runs. The lines on which decisions come back to the person need to be clear.

**Practice at Anthropic.** Anthropic's own teams work this way: delegation is bounded, human judgment is kept for the calls that require it, and the system is improved as Claude learns what works.